Staff at an architecture studio already classify their documents with Microsoft Purview. A developer building a file inventory for the studio wants to show each document's classification beside uploads to Claude, and has been guessing it from file names.

The Compliance API now reports Microsoft Purview sensitivity labels, also called MIP labels. Added on December 9, 2026, the labels are in beta for Claude Enterprise organizations. They appear in these places:

- The Activity Feed shows the labels of files that members upload to a chat or to a project.
- The file metadata endpoint and the chat messages endpoint can also return the labels of files in chats.

To cover uploads to both chats and projects, the inventory reads the Activity Feed. When it processes files within chats, it can get labels from the other two endpoints.